Up to one hour can separate a change to an encryption key from the failures it causes. During that window, calls to the Claude API may go through; once it closes, the affected workspace's requests fail. On Claude Platform, this is what happens when a customer-managed key that has taken effect on a workspace is later disabled or revoked, a case to plan for with the beta Enterprise Frontier Safeguards (EFS) offering.